To send Claude one message from a terminal on API version `2026-10-21`, with no SDK installed, build a JSON body holding `model`, `max_tokens` and `messages`. Add the key from `$ANTHROPIC_API_KEY` in `x-api-key`, declare the body with `content-type: application/json`, and select the version through `anthropic-version`.

```bash
curl https://api.anthropic.com/v1/messages \
  -H "content-type: application/json" \
  -H "anthropic-version: 2026-10-21" \
  -H "x-api-key: $ANTHROPIC_API_KEY" \
  -d '{"model": "claude-opus-5-6", "max_tokens": 1024, "messages": [{"role": "user", "content": "Hello, Claude"}]}'
```

The endpoint that receives this call, `/v1/messages`, is the Claude API's Messages API.